A greenhouse automation agent on `claude-opus-5` asks to open the roof vents, refuses before the application has answered that tool call, and another model finishes the turn. On restart, the controller's recovery job spots the unanswered vent command in the history and prepares to run it.

That command must stay unexecuted. The agent's requests enable Resumable Messages, a Claude API beta under which another model might take over a refused turn, with a `fallback` block marking the handover. The API skips every tool call that has no result and comes before a `fallback` block in the same `assistant` message, and an application must never run a skipped call.

The recovery job therefore needs one more check: if a `fallback` block appears later in the call's `assistant` message, the job leaves the vents alone. The call's block, if complete, still goes back to the API as received.